At closing time, a recording studio's engineer wants the archive assistant to finish the master it is copying, yet not linger over a "delete these takes?" question that nobody answered. Questions should also come singly.

Python thread settings decide this in a client for a Claude Managed Agents session created with async tools (`async_tools={"type": "enabled"}`). Start custom tool runs in ordinary non-daemon threads, so a running tool completes before the program exits. Start approvals with `daemon=True`, so a pending one doesn't delay exit. A shared `approval_lock` shows the person one approval at a time.

```python
approval_lock = threading.Lock()

def confirm(call) -> None:
    with approval_lock:
        result = "allow" if approve(call) else "deny"
    # send user.tool_confirmation; deny if approve raises

threading.Thread(target=confirm, args=(event,), daemon=True).start()
threading.Thread(target=run, args=(event,)).start()
```

`approve` asks the engineer and `run` executes the tool. A waiting approval holds only its own call, and the agent's other work continues.